Every night at 3 a.m., an online bookshop's agent cleans up catalogue data while the team is asleep. To keep the job from stalling, a developer hardcoded "yes" as the reply to every approval request.

That workaround is wrong for Claude Managed Agents. Under the `auto` permission policy, a tool call can pause for approval, and the application answers with a `user.tool_confirmation` event. When nobody is watching the run, the answer should be `deny`. Sending `allow` to every paused call is never the right approach. In the Ruby SDK, inside the loop over the session's event stream, where `event` is a tool-use event:

```ruby
if event.evaluated_permission == :ask
  client.beta.sessions.events.send_(
    session.id,
    events: [{
      type: "user.tool_confirmation",
      tool_use_id: event.id,
      result: "deny"
    }]
  )
end
```

For daytime runs with someone present, the bookshop can ask that person and send `"allow"` or `"deny"` accordingly.